**When a nonconformance report disagrees with its work order**

A nonconformance report (NCR) can contradict the production work order it refers to in two ways that Claude for Manufacturing checks for. It may name a different part from the one the ERP lists for that work order, in which case the two parts are displayed together and the NCR's label is not relied on for same-part history. Or its date may fall before the work order's first recorded output, in which case the two dates are displayed and the NCR does not set the defect's date. On the `ncrs` tab, the data-consolidate skill flags these as `ncr_part_differs` and `ncr_dated_before_wo` respectively.